**When Anthropic can hold a connector's client credentials**

A developer who wants Anthropic to hold the client credentials for an MCP server has to take the directory route into Claude. Adding the server by URL as a custom connector does not offer this option. It is open only to a server that has passed Anthropic's review and is listed as a directory connector. The feature in question is called Anthropic-held client credentials.